A podcast studio generates episode show notes from transcripts with `claude-sonnet-5-5` on the Claude API. One overnight job crashes while reaching for the first item in the reply, yet the error handler around the API call caught nothing and the HTTP log reads 200.

This pattern points to a refusal, which is Claude declining the request. The API delivers a refusal as a successful 200 response, so no error is raised. The signal is `stop_reason`, which holds `refusal`. When the refusal arrives before any output, `content` is an empty array, and that is why indexing into it failed. The relevant fields look like this:

```json
{
  "stop_reason": "refusal",
  "content": []
}
```

The studio's fix is a matter of order: test `stop_reason` for `refusal` first, and read `content` only after that check.